**Three counts that can mislead in Claude Code's `tool_decision` data**

Claude Code's OpenTelemetry event `claude_code.tool_decision` records a tool permission decision, with the tool in `tool_name` and `"accept"` or `"reject"` in `decision`. Simple totals built on it go wrong in three places.

**Refusals can be undercounted.** An analyst who sums rejects for file tools will miss some. Most Read, Write and Edit calls that a `Read` or `Edit` deny rule refuses produce no `tool_decision` event at all. The rule still stops those calls, so a low reject count for these tools isn't evidence that the rule is failing.

**Claude Desktop server usage can be split across two labels.** The `tool_source` attribute reports `"sdk_host_builtin_mcp"` for servers that Claude Desktop provides in-process, but only in a session that Claude Desktop owns. Ownership means that the app launched the session through `claude-desktop`, `claude-desktop-3p` or `local-agent` and that the session isn't a nested child. In nested sessions, including ones that Claude Code itself spawns, the same servers are reported as `"mcp"`. Filtering on `"sdk_host_builtin_mcp"` alone drops those calls.

**Classifier failures can be counted as blocks.** The `classifier_verdict` attribute, which requires Claude Code v2.1.301 or later, holds the outcome of the auto mode classifier's check. A failed classifier request is marked `"unavailable"`, so that value looks like the natural one to alert on. It doesn't catch everything, because a check that breaks down midway can end as `"block"`. During a partial outage the visible symptom may be a higher number of blocks, so an alert for classifier health should watch both values.